Single-field assistants built on Claude are promptable on Claude Platform when end customers ask in their own words and receive Claude's answers as written. The rule holds for an assistant built for one profession, one that covers a single field, and one that works only over the documents of the end customer's company. Of the two classifications, promptable and non-promptable, a narrow subject area is not enough to earn the second. That requires answering solely from sources the developer controls, checking each reply against them, and declining everything else.